Carrying Claude's reasoning from turn to turn has a price in context. An app on the Claude Messages API that appends each full response to `messages` also keeps the thinking blocks from those responses, and these earlier blocks are counted as input. An agent working over many turns therefore spends part of its context on past reasoning. To get that room back, use the feature named thinking block clearing.